To use thinking on Claude Opus 4.7, Opus 4.8, Opus 5, Opus 5.5, Opus 5.6, Claude Sonnet 5.6 or Claude Fable 5, 5.1 or 5.2, a Claude API request uses the adaptive type and carries no token budget:

```json
{"thinking": {"type": "adaptive"}}
```

These models answer a request that carries a thinking budget with HTTP 400. Older models take a budget but also return 400 unless it is strictly smaller than `max_tokens`. In both cases the field at fault is `budget_tokens`.